The stop reason `schema_enforcement_failed` marks a rare Claude Opus 5.6 response that does not match its schema under structured outputs or strict tool use. Code written for Claude Opus 5.5, Claude Opus 5, Claude Opus 4.8, 4.7, 4.6, 4.5 or 4.1, Claude Sonnet 5.5 or Claude Sonnet 5 has not met this value, since those models don't return it. On Amazon Bedrock, an error comes back in its place. Upgrade to the latest SDK version, throw such a response away, and try again with a cap on the number of attempts.